An engineering manager named Hana keeps a simple rule for her insurance-quoting product: nothing ships on an API that is still in a pre-release stage. Her TypeScript developers, who use Claude through Amazon Bedrock, have been waiting on two APIs for that reason, and they also want to experiment with Claude operating a desktop and a web browser.

Version 0.33.0 (2026-08-19) of `@anthropic-ai/bedrock-sdk`, Anthropic's TypeScript Bedrock SDK, is the release to look at. It recorded that the Files API and the Skills API had become generally available (GA). The same release added computer use and browser use toolsets.

Hana's team should confirm that the installed package is at 0.33.0 or later. The GA statement in that release covered the Files and Skills APIs, while the two toolsets were listed as additions.